One workspace or the entire organization? That is the first thing to settle when planning what your AWS KMS key will protect in Claude, and the product you use decides it. If you're on Claude Enterprise, a single key covers everyone in the organization, with no option to add a second. If you're on Claude Platform, you pick a particular workspace and attach the key there. The feature behind both arrangements is customer-managed encryption keys (CMEK), and neither arrangement can be undone once made.